A new hire at a car-rental support chatbot company is handed a ticket that says only "get visibility into our Claude calls." She wants a reading list before she touches code.

Claude Platform documents OpenTelemetry tracing on five pages, all under `https://platform.claude.com/docs/en/`:

- The overview (`manage-claude/opentelemetry.md`) compares SDK and API tracing coverage and shows example traces.
- The SDK tracing page (`manage-claude/opentelemetry/sdk.md`) gives install commands and tracer provider setup.
- The API tracing page (`manage-claude/opentelemetry/api.md`) explains how to add a destination.
- The telemetry destinations API reference (`api/beta/organization/telemetry_destinations.md`) lists requests and their fields.
- The span reference (`api/opentelemetry/spans.md`) lists span names, parents, children and attributes.

Starting with the overview suits her ticket, since it shows what each kind of tracing covers before she picks a setup page.